**Q: There's a tab called "Claude Log" at the front of my workbook. I turned logging off, so won't it disappear on its own?**

No, it stays until someone deletes it. While session logging is on, Claude for Excel keeps a sheet named `Claude Log` as the workbook's first tab and adds one row for each exchange. A row holds the date, a summary of what you asked, what Claude did, and the result.

That sheet is ordinary workbook content. Turning session logging off does not remove it, and it travels with the file when the file is shared, so recipients get the log too. Delete the `Claude Log` sheet yourself if you no longer want it in the workbook.